**Q: After I set `outputStyles` in my Claude Code plugin's manifest, the styles in my `output-styles/` folder disappeared. Bug?**

That's the intended behavior. Setting `outputStyles` in `.claude-plugin/plugin.json` replaces the default `output-styles/` scan, so only the output style files or directories you list are used. The key accepts one path or an array of paths, so name the default folder too if you want both.

`workflows` behaves the same way. It takes a path or array of paths to workflow `.js` files or directories, and setting it replaces the default `workflows/` scan.

```json
{
  "name": "deploy-tools",
  "outputStyles": ["./styles/", "./output-styles/"],
  "workflows": ["./custom-workflows/", "./workflows/"]
}
```